**Can I filter Claude token usage by a claude.ai Project's name, or by part of its ID?**

Neither works. The `claude_project_ids[]` filter on the beta Claude API endpoint `GET /v1/organizations/analytics/usage` takes Project IDs and matches them exactly, so supply each full ID. They look like `claude_proj_...` or `chan_...`, for example.

```
GET /v1/organizations/analytics/usage?starting_at=2026-03-01T00:00:00Z&claude_project_ids[]=claude_proj_...
```

Usage that happened outside a Project never matches this filter, so the result covers only the Projects you list, up to 100 of them. For values per Project, add `group_by[]=claude_project_id`. That grouping can lower the 31-day range limit and can require you to set `ending_at`.